**`match.path_patterns` in Update Bundle Domain**

`match.path_patterns` holds the RE2 regular expressions that select which paths a Claude Tag Bundle Domain covers. A Bundle Domain is a Bundle's network rule, changed with the Claude API's beta Update Bundle Domain endpoint. The patterns are sent as the whole list, and each one can match anywhere in the path. Setting the field to null covers every path.

```json
{"match": {"path_patterns": ["^/docs(/|$)"]}}
```